Ten minutes into a session, a picture-book editor told the publisher's assistant that every page must stay under 40 words and that chapter one is final. The assistant later asked a helper to "tighten the manuscript". The helper rewrote chapter one and left long pages long.

The helper never saw those instructions. In a Claude Managed Agents multiagent session (beta), a subagent sees none of the coordinator's conversation. Threads share the container's filesystem, but each keeps its own history. Every delegated task must carry three things: the paths, the constraints and the report format. A complete handoff reads:

```text
Edit the chapter files in drafts/, except chapter1.md, which is final.
Keep every page under 40 words. Write results to /mnt/session/outputs/.
Report a list of: file, page, old word count, new word count.
```

The developer adds a rule to the coordinator's `system` prompt that each task must include all three.